Two edge cases deserve handling when Java code routes Claude's tool calls: a name the application does not recognize, and input that parses to `null`. With the beta `BetaToolUseBlock` of the Anthropic Java SDK, the first case can end in an exception that reports the name:

```java
throw new IllegalArgumentException("Unknown tool: " + toolUseBlock.name());
```

The second can return a fallback. For a tool class `GetWeather` whose `execute()` method returns a `Weather` object:

```java
GetWeather tool = toolUseBlock.input(GetWeather.class);
return tool != null ? tool.execute() : new Weather("unknown");
```

Both guards belong in the application's tool dispatcher method.